**Suggesting a plugin by the files in play**

To make Claude Code recommend a marketplace plugin once Claude has opened a certain kind of file during the session, such as Terraform `.tf` files, describe the paths with globs. Letter case doesn't matter, and path separators are normalized to forward slashes before the comparison. A plugin can carry up to 10 such globs, each no longer than 256 characters.

```json
"signals": { "filesRead": ["**/*.tf"] }
```

The signal that holds these path patterns in a `marketplace.json` `relevance` block is `filesRead`.